**Lab notebook: tuning a literature-review assistant on the Claude API**

*Entry 1.* The assistant runs at `high` effort, the setting that scales thinking and tool-call depth, and users complain about waiting. Anthropic's published runs on research and knowledge work show nearly flat curves. `high` bought nothing measurable over `medium`, which reached the same accuracy for noticeably less. `low` gave up a few points and cut a third to a half from cost per task. Lower effort is faster as well. These results are directional and depend on the model, so I will sweep ours by changing only this field, one session per level:

```json
{"output_config": {"effort": "medium"}}
```

*Entry 2.* Plan for a mixed curve, where some tasks flip between levels and others don't: keep routine user turns at the lower setting and raise effort only on turns that need it. That calls for the per-message form of effort, which keeps the cached prefix, whereas a top-level change mid-session invalidates the cache. I need to confirm where the per-message form is accepted. Something must also pick the hard turns. Our interface knows the task type ("look up a citation" or "compare studies"), which spares us a classifier, whose own cost and mistakes would count against the saving. The scheme goes through the eval before release.

*Entry 3.* Waiting time is the main complaint, so one more candidate is to tell Claude that time matters and show it the elapsed time. The published runs ended sooner and cost less per task, with a small loss of score. I will test it separately and keep it only if the eval accepts that loss.